**Which span IDs `tool_decision` and `tool_result` carry**

In Claude Code with beta tracing enabled, the `tool_decision` event carries the `trace_id` and `span_id` of the tool call's `claude_code.tool.blocked_on_user` span. That holds when the call is decided by a permission rule, the permission mode, an answer to a permission prompt in the terminal, or an Agent SDK `canUseTool` callback. The `tool_result` event points somewhere else: in the main session, outside subagents and Code Mode, it carries the IDs of the `claude_code.interaction` span, the root span of the turn.